An agent's MCP calls can fail if it begins sending signed identity tokens to an MCP server or gateway that isn't yet prepared to accept them. To avoid that on a self-hosted Claude Managed Agents server, finish the receiving side before turning on token sending for the agent. This sequencing applies to agent identity, the feature that names an agent in a short-lived JWT.